**Troubleshooting: I added `cache_control` and my Claude API call was no faster**

*Symptom.* A Python application using the Anthropic SDK marks a large text block with `"cache_control": {"type": "ephemeral"}`, sends one request, and sees about the same latency as before.

*Likely cause.* The request was the first one with that `cache_control`. Prompt caching, which stores prompt context for reuse, shows its benefit only from the second call onward. A first call processes all tokens and saves them, so its timing resembles an uncached call. Subsequent calls with the same `cache_control` are the ones that read the stored entry.

*How to confirm.* Inspect the `usage` object on the response. The Claude Cookbook prompt caching tutorial (August 14, 2024) reads the two cache fields with `getattr` and a fallback value:

```python
written = getattr(response.usage, "cache_creation_input_tokens", 0)
read = getattr(response.usage, "cache_read_input_tokens", 0)
print(response.usage.input_tokens, response.usage.output_tokens, written, read)
```

Tokens written to the cache appear in `cache_creation_input_tokens`, and tokens served from it appear in `cache_read_input_tokens`. The fields `input_tokens` and `output_tokens` cover regular input and output.

*What a hit looks like.* In that tutorial's run with `claude-sonnet-4-5` on Pride and Prejudice, the cache-hit call showed 187,347 cache read tokens, 8 output tokens and just 16 under `input_tokens`. A small `input_tokens` value next to a large cache read count means the document came from the cache.

*If the hit is faster by less than you expected.* The tutorial's summary described reads from an existing cache as 2-10x faster, yet its own single-turn measurement with `claude-sonnet-4-5` came out at 1.9x, slightly under that range. Time your own second call against an uncached baseline instead of assuming a figure from the range.